Watching Claude run AWS CLI commands for her analytics team, Rosa notices that the credentials in its environment look fake. She considers pasting real keys into the conversation so that the commands will authenticate.

She doesn't need to. With a Claude Tag custom connector of the **AWS SigV4** credential type, the cloud sandbox where Claude's session runs holds no real AWS credentials. Claude can call the endpoint with `curl`, an AWS SDK or the AWS CLI. A CLI or SDK signs the request with placeholder values. Agent Proxy, which handles outbound requests at the boundary, then strips that signature and re-signs the request with the credential stored in the connector before it leaves for AWS.

The real access key ID and secret access key belong in the connector form, along with the AWS endpoint host under **Allowed websites**, for example `s3.us-east-1.amazonaws.com`. The hostname must be in a form that Agent Proxy can sign.